**Side effects of `setFullCostBasisInventoryConfiguration`**

`setFullCostBasisInventoryConfiguration`, the TRES Finance mutation that toggles full inventory saving for a sub-transaction, does more than change a setting. The tres-cost-basis skill in the TRES Finance plugin for Claude Code states that the call deletes existing cost basis records for the affected asset. It also triggers a cost basis recalculation automatically.

```graphql
mutation SetFullCostBasisInventoryConfiguration(
  $subTransactionId: ID,
  $enableFullInventory: Boolean
) {
  setFullCostBasisInventoryConfiguration(
    subTransactionId: $subTransactionId,
    enableFullInventory: $enableFullInventory
  ) {
    success
  }
}
```